A veterinary clinic network runs an agent on the Claude API that pulls a pet's records, checks vaccine schedules and drafts a reminder. The developer wants one dial for how much work Claude puts into each job and assumes any such dial would only shorten its private reasoning. Effort is that dial, and it reaches further. It sets how many tokens the model spends across thinking, reply text and tool calls, and the split among those three differs from one Claude model to another. Because this agent runs in a loop, a new effort level usually changes how many calls it makes as well. After adjusting effort, the developer should track output tokens and calls per task on the eval (a fixed set of scored test tasks), and should measure again on any other model instead of carrying the proportions over.